**Foundry direct deployment names**

Foundry direct, the connection path on which Claude's Office add-ins call Microsoft Foundry directly, needs a Microsoft Foundry resource with at least one Claude model deployed. It also places a rule on how those deployments are named: each deployment name must use the default model ID, for example `claude-opus-4-8`. Custom deployment names do not meet the requirement.